**The IP allowlist applies to callers, not to agents**

The IP allowlist (beta) screens the requests that your organization sends to covered Claude API endpoints. Agents in Claude Managed Agents (beta) fall outside it. A session in a cloud environment has no IP address to enter, and this stays true when a scheduled deployment starts the session. What the agent can reach is a separate setting: set the environment's `networking.type` to `limited` and allow only the hosts the agent needs. For Managed Agents, the allowlist is available only on the first-party Claude API.